Lucía is a computer science student who keeps her projects in a Linux shell on her Windows laptop. She runs Claude Code there, has Chrome open on the Windows side, and has spent an evening reinstalling the browser extension because she wants Claude to try out her class project's web pages.

Reinstalling can't fix this, because the environment is the obstacle. Claude Code's Chrome integration, which connects Claude Code to the Claude in Chrome extension for browser automation, isn't supported on Windows Subsystem for Linux (WSL), which is the Linux shell she uses. Meeting the other requirements, such as a direct Anthropic plan (Pro, Max, Ultra, Team, or Enterprise), a `/login` sign-in, and extension version 1.0.36 or later, doesn't change that. To use `claude --chrome` in a supported setup, Lucía has to run Claude Code outside WSL.